The Google Cloud Marketplace subscription for Claude Models on Google Cloud (Anthropic managed) is made once. Adding another Google Cloud project doesn't call for a second subscription. Instead, repeat the "Set up your account" steps from the docs in the new project, beginning at step 2. If one of those steps fails, the docs have guidance on troubleshooting account setup.